`_template/PREFLIGHT.md`, the pre-flight checklist of anthropics/claude-code-playground, ends with two items. The first says that an entry's README follows the template `_template/README.md`, names the public model used and explains how the entry was built. The second says that the private repository's pre-flight scan passes locally. Both are confirmed before the contributor opens a pull request.